**The variant manifest**

A variant manifest is the record that the design-space-explore skill in Anthropic's Claude for Manufacturing plugin builds when it generates CAD variants. The `trade-study-report` skill consumes it for scoring. It holds one row per variant, whether or not that variant was generated, following the contract in `../../../shared/contracts/variant-manifest.md`.

Each row carries five fields. The `variant_id` is stable and traceable to its parameter set. Under `parameter_values` there is one entry for each parameter in `parameters_varied`. The `status` is one of `generated`, `regeneration_failed`, `skipped` or `hand_authored`. The `properties` field holds whatever the CAD model could compute. Lastly, `source_ref` lets every downstream score be traced back to the run.

Two rules keep the record from misleading the scoring step. The first concerns missing measurements: a property that could not be computed is left absent and is never written as zero. A variant recorded with `mass: 0` reads as massless, so it would win outright on a weight criterion where lower is better, even though nobody could measure it. The second concerns missing rows: failed and skipped variants always stay in. Without them the manifest would describe a narrower design space than was explored, and `trade-study-report` would score against it unaware of the gap.

The manifest also carries `variant_count_confirmed`, which records that the engineer approved the number of variants. Because design-space-explore generates nothing without that confirmation, its own manifests always show `true`. A `false` value can appear only when `trade-study-report` receives a hand-authored manifest that was never routed through design-space-explore. That case is why `trade-study-report` checks the field instead of assuming its value.